Five attempts, a fixed 5-second wait between them and a 10-second limit on the handshake are the defaults for a Zoom RTMS (Real-Time Media Streams) bot's first WebSocket connection. The wait stays constant from one attempt to the next, and all three values can be changed. In the RTMS bot guide of the partner-built Zoom plugin, in Anthropic's knowledge-work-plugins repository, they appear in the `rtmsConfig` object under these names:

```javascript
connection_max_attempts: 5,
connection_retry_delay_ms: 5000,
connection_timeout_ms: 10000,
```